**`owner_type` on List Plugins**

`owner_type` is an optional query parameter of List Plugins (`GET /v1/organizations/plugins`) in the Claude API, and it takes one of two values. The value `organization` returns Plugins in the organization's plugin marketplaces. The value `user` returns Plugins in members' personal plugin marketplaces. List Plugins works for Claude Enterprise organizations only, and not where HIPAA readiness is enabled.

```bash
curl 'https://api.anthropic.com/v1/organizations/plugins?owner_type=organization' \
    -H 'anthropic-version: 2026-10-21' \
    -H "Authorization: Bearer $ANTHROPIC_API_KEY"
```